Civic IQ, listed in the Claude marketplace, is meant for companies that sell to US state and local government. According to its listing, it helps those companies find and win public-sector work from inside Claude. The user puts a question in plain language, and Civic IQ searches its government data, which includes solicitations, meeting signals, agency contacts and vendor spend. A Civic IQ account is required.